**Architecture decision record: ship the full API documentation inside our Agent Skill**

*Context.* We are writing a custom Agent Skill, a directory of instructions and files that Claude loads on demand, for our internal billing API. We have a long API manual, dozens of schema files and a folder of sample requests. One proposal was to condense all of it into a short summary to protect Claude's context window.

*Decision.* We will bundle the material in full, split into separate files that `SKILL.md` references.

*Reasons.*

1. These files belong to Level 3+ of a Skill, the tier of bundled files that load as needed. That tier takes extra Markdown instructions, executable scripts, and reference materials such as database schemas, API documentation, templates or examples. Claude opens such a file only when it is referenced.
2. A bundled file uses no tokens until Claude accesses it. Unused content carries no context penalty, so there is no practical limit on what a Skill can bundle, including comprehensive API documentation, large datasets and extensive examples.
3. File access is on demand. When a task needs one schema out of dozens, Claude reads that single file, and the others remain on the filesystem at zero tokens.

*How we sort the content.* Each content type in a Skill has a distinct strength. Advice on choosing between endpoints goes into Markdown instructions, which suit flexible guidance. Steps that must be reliable go into code. The manual, schemas and samples stay as reference resources, which serve factual lookup.

*Consequences.* A reference file does load into context when Claude reads it, so we keep one topic per file rather than one huge document. Every file also needs a reference pointing to it, since Claude accesses only referenced files.